**Why the first message on a proxied SSH host fails and the second works**

A user of Claude Desktop on third-party (3P) opens an SSH remote session on a Linux host behind a proxy, sees the first message fail to connect, and finds that the next one goes through. This pattern fits the login-shell fallback in Claude Desktop 20.3155.0 or later, which picks up proxy and certificate variables from the SSH user's login shell (such as `/etc/profile.d`) only once a connection failure has happened. Putting `HTTPS_PROXY` under `env` in Claude Code's settings on the host prevents that failure. The fallback never applies when Claude Code managed settings, on either device or host, define a proxy or certificate variable.